A support supervisor at an internet provider has just been given access to a tool that links Claude with his team's voice agents, and he is unsure what to type first.

The Synthflow plugin's listing in the Claude marketplace gives four example prompts for working with the Synthflow AI voice-agent platform:

- "Create a new inbound support assistant with a friendly tone that greets callers and routes billing questions to a human."
- "Pull the transcript and outcome of my last 10 calls and summarize the most common reasons people called."
- "Review the last 100 calls for my Appointment Booking agent and flag anything that went wrong."
- "Audit my workspace: which assistants have no phone number assigned, and which numbers are unused?"

The examples cover building an assistant, summarizing calls, flagging problems and auditing a workspace. Wanting to know why customers phone in, the supervisor picks the second.